**`subagentPromptCacheTtl`**

`subagentPromptCacheTtl` set to `1h` makes Claude Code keep a dynamic workflow agent's prompt cache for one hour. Without it, that cache lasts five minutes, and this default applies on a Claude subscription as well. The reason is that requests from workflow agents, the subagents a workflow script spawns, sit outside the cache TTL (time-to-live) bucket used by the main conversation. The longer lifetime has a cost: the API charges a higher rate for 1-hour cache writes.